**I've used the Claude API from Python, where I write `max_tokens=1000`. I figure the PHP SDK takes the same `max_tokens` name?**

The Anthropic PHP SDK spells that argument in camelCase: `maxTokens`. A Messages API call passes `model`, `maxTokens` and `messages` as named arguments, and each message is an array with `role` and `content` keys:

```php
<?php
require 'vendor/autoload.php';

use Anthropic\Client;
use Anthropic\Messages\Model;

$client = new Client();

$message = $client->messages->create(
    model: Model::CLAUDE_OPUS_5_6,
    maxTokens: 1000,
    messages: [
        ['role' => 'user', 'content' => 'What should I search for to find the latest developments in renewable energy?'],
    ],
);
```

`Client` comes from the `Anthropic` namespace and is constructed here without arguments. The model constant for `claude-opus-5-6` belongs to `Anthropic\Messages\Model`.